Grace hops between a git-tracked game project and a plain folder of notes. She wants one line at the bottom of Claude Code with the model, the folder and her git counts, and no empty git labels when she is in the notes folder.

The caching example for the Claude Code status line prints `[MODEL] 📁 DIR | 🌿 BRANCH +STAGED ~MODIFIED` when a branch is cached and only `[MODEL] 📁 DIR` otherwise. The model comes from `model.display_name` in the JSON input on stdin, and the directory is the base name of `workspace.current_dir`. In Bash, with `input` holding stdin and the git values read from the cache file:

```bash
MODEL=$(echo "$input" | jq -r '.model.display_name')
DIR=$(echo "$input" | jq -r '.workspace.current_dir')

if [ -n "$BRANCH" ]; then
    echo "[$MODEL] 📁 ${DIR##*/} | 🌿 $BRANCH +$STAGED ~$MODIFIED"
else
    echo "[$MODEL] 📁 ${DIR##*/}"
fi
```